Dog groomers type booking changes into a salon assistant that displays each one immediately under a locally generated key. When the agent's feed reports a message as processed, the app can't tell which on-screen entry it refers to, because the identifiers don't match.

Claude Managed Agents assigns `event.id` on the server, so a message drawn before that point doesn't have it yet. Linking the two is left to the application, and two approaches are typical. The first uses the return value of `events.send()` (`client.beta.sessions.events.send` in the TypeScript SDK). The second relies on FIFO (first in, first out) ordering: the app queues its local entries and pairs the oldest unmatched one with the next new `user.message` ID.

A `user.message` appears twice, with `processed_at` as `null` and then with a timestamp, so FIFO pairing happens only the first time an ID is seen.